**Q: Must every item in a Claude Managed Agents roster use the same format? I have one bare ID, one agent I want versioned, and I'd like the lead to clone itself.**

Mixing is fine. In a `multiagent_20261001` block (beta), `subagents.predefined_agents` accepts three entry shapes in one list:

```python
"predefined_agents": [
    "agent_abc123",
    {"type": "agent", "id": test_writer.id, "version": 4},
    {"type": "self"},
],
```

The bare string is shorthand that references the latest version of a stored agent. The second shape is an agent reference, `{type: "agent", id, version?}`, with `version` optional; in this Python snippet `test_writer` is a previously created agent. The third, `{type: "self"}`, lets the coordinator (the delegating agent) spawn copies of itself. A roster may contain at most one `self` entry.